To make the `ant` CLI or an Anthropic SDK authenticate as an admin while you connect your own Google Cloud Storage bucket to Enterprise Frontier Safeguards (beta), the environment needs one value added and one taken away. What you add is an access token with the `org:admin` scope, from an account with the admin role, stored in `ANTHROPIC_AUTH_TOKEN`. What you take away is `ANTHROPIC_API_KEY`, which these tools would otherwise send to the Claude Platform Admin API in place of the token.